**Three light techniques for shaping the format of Claude's output**

Format means the visible shape of a response: paragraphs, lists, headings, emphasis. On the Claude API, much of that shape can be steered with a sentence or two in the prompt, before any long rule set is needed.

The first technique is positive instruction. A prohibition such as "Do not use markdown in your response" names only the unwanted outcome. The sentence "Your response should be composed of smoothly flowing prose paragraphs." names the goal, and stating the goal is the more effective approach.

The second technique is the XML format indicator. The prompt asks Claude to place part of its answer inside a tag whose name describes the style, as in "Write the prose sections of your response in <smoothly_flowing_prose_paragraphs> tags."

The third technique concerns the prompt's own appearance. How a prompt is formatted might influence how Claude formats its reply, so the prompt should resemble the output you hope to get. A newsletter tool that wants essays can rewrite a bulleted prompt as paragraphs, because taking Markdown out of the prompt can reduce Markdown in the response. This is a tendency and carries no guarantee.

The three can be combined in one short, Markdown-free prompt:

```text
You write the weekly gardening newsletter. Your response should be composed of smoothly
flowing prose paragraphs. Write the prose sections of your response in
<smoothly_flowing_prose_paragraphs> tags.
```

Models differ in how tightly they hold to formatting directions. Claude Sonnet 5.6 follows them very closely. If the newsletter should include a planting list, any rule against lists has to come out of a prompt sent to Claude Sonnet 5.6.